**`client.organization.analytics` (Anthropic TypeScript SDK)**

`client.organization.analytics` groups seven sub-resources: `summaries`, `users`, `apps.chat.projects`, `connectors`, `plugins`, `skills` and `artifacts`. Each exposes a single method, `list({ ...params })`. Every one of those calls is a GET request to a path under /v1/organizations/analytics/, and each returns a page cursor type, meaning a type whose name ends in `PageCursor`.

```ts
client.organization.analytics.summaries.list({ ...params })
client.organization.analytics.users.list({ ...params })
client.organization.analytics.apps.chat.projects.list({ ...params })
client.organization.analytics.connectors.list({ ...params })
client.organization.analytics.plugins.list({ ...params })
client.organization.analytics.skills.list({ ...params })
client.organization.analytics.artifacts.list({ ...params })
```